**Isn't `body` always the safe thing to show for peer messages?**

We run a Claude Code version older than v2.1.299 with the TypeScript Agent SDK, and I assumed that whenever `body` exists, it's complete.

On your version it may not be. Before Claude Code v2.1.299, the `body` field on the peer origin of a merged turn contains only the first message, so a UI that relies on it leaves out the rest. For those versions, take every peer message (sent by a teammate, a subagent or another Claude Code session) and render the message text in `message.content` as plain text, tags and notes included, whether or not `body` is present.

From v2.1.299 on, render `name` and `body`, and fall back to the plain message text only when `body` is missing.